A greeting-card generator has a "creativity" slider that feeds the `temperature` parameter of its Claude API requests. Pushing it to 1.5 produces HTTP 400, and after the team moves to a newer API version, every slider position fails.

The rule depends on the API version. On `2023-06-01`, `temperature` must be between 0.0 and 1.0, and an invalid value returns a 400. On `2026-10-21`, sending any `temperature`, `top_p` or `top_k` returns a 400 on every model.

For `2026-10-21`, the fix is to delete all three parameters and disconnect the slider. Staying on `2023-06-01` with values clamped to 0.0-1.0 satisfies the range check, but some models still reject these parameters. Claude Opus 5.6, Claude Opus 5.5, Claude Opus 5, Fable 5/5.1/5.2, Opus 4.8 and Opus 4.7 return a 400 for any of them.